**Checking how much budget is left**

Noor, a marketing copywriter, keeps a tally on a sticky note of how heavily she has used Claude Desktop this month, because her agency's LLM gateway caps her usage and she has a campaign due Friday.

The app can show her the real numbers. Under **Settings > Usage**, Claude Desktop users on a gateway can see their own limits: the share used, the reset time, and the spend. A notice also appears above the message box when they come close to a limit.

This depends on the agency's setup. A Claude apps gateway that sets a spend limit needs nothing further, while another gateway has to answer Claude Desktop's usage request. If Noor authenticates with a static API key or the `x-api-key` auth scheme, Claude Desktop doesn't request the limits.